**Model check, then prefix check: order of evaluation**

The model check and the prefix check are the two tests that the Claude API runs on a `thinking` block replayed in a later request, and their order is fixed. The model check comes first and asks whether the model serving the request reads blocks from the model that produced this one. Only after that does the prefix check run, asking whether the conversation before the block is unchanged. Model compatibility is therefore evaluated ahead of any question about edits to the history.